Client Authorization (Chatbot) is one of Zoom's four OAuth 2.0 flows, and it uses the grant type `client_credentials`. It is meant only for building a Zoom Team Chat bot whose app needs the `imchat:bot` scope. The OAuth flows guide of the partner-built Zoom plugin, in the anthropics/knowledge-work-plugins repository, describes this flow as simpler than Server-to-Server (S2S) OAuth.